**Q: Rolled back self-hosted Claude Managed Agents to 0.17.x. It's been stable for a while. Safe to re-enable idle cleanup?**

No. On release 0.17.x or earlier, leave idle cleanup off until you upgrade again, however long the deployment has been stable. Idle cleanup deletes a session's `/workspace` files once the session has been idle for a set time, and on those releases it can delete files that you still need.

Keep `dispatcher.retentionDays` at `0` on Kubernetes, or `CMA_SANDBOX_WORKSPACE_KEEP=0` on Docker Compose. Idle sessions hold on to their files in the meantime, so monitor disk space. After you upgrade, and provided that you aren't still waiting out a recent database restore, copy the files that you want to keep and then put the limit back.